Consider two organizations that each generate articles through the Claude API using a supported Claude model. Both sets of articles carry a mark, yet in neither case does the mark hold information about the organization or about the developer who made the call. Carrying nothing about the requester is a property of Anthropic's text watermark, which also adds no tokens or hidden characters to the generated text.